**How can I tell in advance whether OAuth sign-in to our tunneled MCP server will work in Claude Enterprise without extra setup?**

Ask three things about your authorization server, meaning your identity provider. Is it public? Does it publish public endpoint URLs? Is it free of any source-IP allowlist that blocks Anthropic? If all three answers are yes, skip the extra setup.

Otherwise, expect one of two failures. By default, Claude reads the OAuth URLs from metadata documents, and a private authorization server usually lists internal hostnames there, so sign-in fails. A public authorization server fails as well when its source-IP allowlist blocks Anthropic's outbound IP addresses. Both cases have the same remedy: send Claude's calls to the authorization server through the MCP tunnel, in addition to its calls to the MCP server.